**Dispatching on the tool name in an agent loop**

An agent loop that reads `tool_use` blocks after a `stop_reason` of `tool_use` will meet one that no custom handler matches once async tools are in use on the Claude Messages API. Its `name` is `wait`, and it means that the model, for example `claude-opus-5-6`, has nothing else to do or say until a result arrives. The `input` may carry a cap for this single wait, as in `{ "timeout_seconds": 120 }`, though the field is optional. Nothing on the API side acts on `timeout_seconds`.